**There's no wildcard in `rm -rf "$TMPDIR/mnt"`, so why does Claude Code treat it as dangerous?**

A wildcard isn't needed for this one to go wrong. If `$TMPDIR` expands to nothing, what's left of the target is `/mnt`, a directory directly under the filesystem root, and the command removes it. Claude Code protects top-level directories like that from `rm` and `rmdir` as critical paths.

For that reason, a shell variable followed by one common top-level directory name counts as a critical path. Names such as `mnt`, `tmp`, `usr` and `Users` trigger it. Once the command is recognized as a critical-path removal, an allow rule can't approve it.